Does an action that runs through an outside tool server need its own kind of reply? The developer of a climbing gym's membership assistant has started sketching a second reply class in Java for that purpose.

It isn't needed. A Claude Managed Agents stream reports agent tool calls and MCP tool calls (calls to tools on an MCP server) as distinct event variants, so the loop needs two branches. Both variants expose `id()` and `evaluatedPermission()`, and both are answered with the same `BetaManagedAgentsUserToolConfirmationEventParams` event.

```java
var ask = Optional.of(BetaManagedAgentsAgentEvaluatedPermission.ASK);

// inside the event loop
if (event.isAgentToolUse()) {
    var call = event.asAgentToolUse();
    if (call.evaluatedPermission().equals(ask)) confirm.accept(call.id(), approve(event));
} else if (event.isAgentMcpToolUse()) {
    var call = event.asAgentMcpToolUse();
    if (call.evaluatedPermission().equals(ask)) confirm.accept(call.id(), approve(event));
}
```

Both helpers are the developer's own. `confirm` is a `BiConsumer<String, Boolean>` that sends that event with the call ID and `ALLOW` or `DENY`. `approve` makes the decision and denies when unattended.